**Q: The loop finished, great, but `response.content` is a list of blocks. How do I print just what Claude Fable 5.1 answered?**

Search the last response for its first block of type `"text"`. Content from Claude Fable 5.1 can include other block types, such as thinking blocks, so selecting by type is what finds the answer. With the Anthropic Python SDK, one line placed after the loop does it:

```python
print(next((block.text for block in response.content if block.type == "text"), ""))
```

The generator yields the text of each text block, and `next` takes the first. The second argument, `""`, is the fallback: a response with no text block produces an empty string. Run this once the loop has exited, which happens when `response.stop_reason != "tool_use"`.